**Q: I've written acceptance tests for years. Does the Canopy plan include end-to-end checks as numbered steps, as I'd expect?**

It does. The Canopy build plan (`prompts/canopy/BUILD_PLAN.md` in Anthropic's archived `riv2025-long-horizon-coding-agent-demo` repository) has a final integration test made of numbered, step-by-step scenarios using sample projects.

Scenario 1 follows a first-time user who creates "My First Project" with key "MFP", then clicks "Create issue" or presses C, and verifies that the issue appears in "To Do" as MFP-1.

Scenario 2 covers sprint planning in the project "Sprint Test" (key "SPR"). The tester creates 5 issues, drags 3 from the backlog into "Sprint 1", clicks "Start Sprint" and moves issues across the board. After all are done, the tester clicks "Complete Sprint" and checks that the completion dialog shows stats.